`unset CMA_SANDBOX_WORKSPACE_KEEP` is the first of the steps that leave only the database running in a Docker Compose restore of self-hosted Claude Managed Agents. Idle cleanup is turned off before a restore, and a value of this variable in your terminal can turn it back on.

```bash
unset CMA_SANDBOX_WORKSPACE_KEEP
docker compose down
```

Run `docker compose down` in the Compose directory where you last started the stack.